# Wonder's tools compared by what they name

The Wonder plugin, a design canvas for Claude in the Claude marketplace, lists 24 tools. Eighteen of them name a specific object: a file, a session, an artboard, an element, an image or an action. The table sorts those eighteen by that object.

| Object | Count | Tools |
|---|---|---|
| File | 3 | `list_files`, `open_file`, `close_file` |
| Session | 1 | `finish_session` |
| Artboard | 3 | `create_artboard`, `get_artboards`, `finish_artboard` |
| Element | 6 | `find_elements`, `get_element_code`, `get_element_tree`, `duplicate_elements`, `rename_elements`, `delete_elements` |
| Image | 3 | `fetch_image_content`, `fetch_image_description`, `prepare_image_upload` |
| Action | 2 | `list_actions`, `execute_action` |

Elements form the largest of these groups, with twice as many tools as files, artboards or images.

Several verbs recur across the groups. The prefix `list_` appears for files and for actions. The prefix `finish_` appears for an artboard and for a session, whereas a file has `close_file`. Only the image tools use `fetch_`, once for content and once for a description.

Other verbs occur a single time in Wonder's list. The only name starting with `create_` is `create_artboard`, the only one starting with `delete_` is `delete_elements`, and the only one starting with `execute_` is `execute_action`. In the same way, `prepare_image_upload` is the sole name that mentions an upload, and `find_elements` is the sole name that begins with `find_`.